The advice-handling paragraph of Anthropic's Haiku coding prompt tells a Claude Haiku 4.5 executor to give serious weight to what the stronger advisor model says through the Claude API's beta advisor tool. It names two grounds for adapting. One is a step the executor followed that failed empirically. The other is primary-source evidence contradicting a specific claim, as in "the file says X, the paper states Y." A passing self-test does not qualify, because it is evidence only that the test doesn't check what the advice is checking.